**Listing a skill's versions through a Foundry resource**

A Foundry resource name, a Foundry API key and a skill ID are the three values in this request for a skill's versions:

```bash
curl https://$ANTHROPIC_FOUNDRY_RESOURCE.services.ai.azure.com/anthropic/v1/skills/$SKILL_ID/versions \
    -H 'anthropic-version: 2026-10-21' \
    -H "api-key: $ANTHROPIC_FOUNDRY_API_KEY"
```

The resource name becomes the first part of the hostname, `/anthropic` precedes the versioned path, and the credential goes in the header called `api-key`. That is how the Claude API's beta List Skill Versions endpoint is invoked on Microsoft Foundry.